Anthropic Skills, the pre-built Agent Skills available on the Claude API such as `xlsx` and `pptx`, get new versions from Anthropic as updates are made. Each version is identified in date format, with `20251013` as an example. A Messages API request that needs stable behavior should put an exact date-format value in the `version` key of the Skill's `container` entry. Omitting `version` or setting it to `"latest"` selects the newest version instead.